A concert-venue ticketing team moves its seating-FAQ bot into a new workspace reserved for production. The trust settings point at the new workspace, the cloud token is valid, and yet the swap for Claude API access now fails.

One thing to check is workspace membership of the service account (`svac_...`), the non-human identity that the bot acts as. Every service account is automatically a member of the organization's default workspace. For any other workspace, it has to be added as a member.

In Workload Identity Federation, each federated token is scoped to one workspace, and the exchange fails if the service account isn't a member of that workspace. The team adds the bot's service account to the production workspace. Switching to a service account key scoped to the organization would not avoid this step, because the membership requirement applies to those keys too.